**Okay, I've tried signing in to this connector three times now and Claude keeps failing at the authentication step. What should I try next?**

Start by disconnecting the connector in Claude, then connect it again in a private window with your other Claude tabs closed.

If authentication still fails, go to the service's own settings, remove Claude's access there, and connect once more from Claude. The block can also be on the service's side: its admin may need to turn on access.

It's worth ruling out the basics too. Check that your internet connection is stable, that you have an active account with the service, and that you meet any permission or account type requirements it has.